A note-taking app lets Claude file notes through a tool, and the developer pulls the arguments out with regular expressions. The patterns worked on Claude Sonnet 4. On Claude Sonnet 5.6, some extractions break, and exact comparisons against stored text occasionally fail.

Two changes to tool input are involved. First, Claude Sonnet 5.6 can escape tool call arguments differently from Claude Sonnet 4.5, Claude Sonnet 4 and Claude Haiku 4.5. A standard JSON parser should replace the regular expressions. In Python, given the arguments as JSON text in `raw_arguments`:

```python
import json

args = json.loads(raw_arguments)
```

The second change applies when coming from Claude Sonnet 4: on Claude Sonnet 5.6, string values keep their trailing newlines. Any code that needs an exact match should be checked, since a parsed value may now end in a newline.